A reviewer who opens an eval case and finds only a filename cannot look at the plot the app generated or the PDF it was given. The claude-api skill's hill-climbing workflow (iteratively improving a Claude app against a fixed eval) therefore asks that screenshots from computer use, input images and PDFs, generated HTML/SVG/plots and model-written files be viewable by a person. Slots for these already exist in the full report viewer, so the runner just supplies their contents. The place where they appear is the viewer's Transcripts tab. Without the full viewer, the reviewer opens each file from its referenced path.